**Q: We run a self-hosted Claude Desktop deployment, and users keep asking whether Claude can look things up online. Is there a supported way to give it web search?**

Yes. For third-party (3P) deployments, Claude Desktop v1.15962.0 (2026-06-25) added a managed built-in tool named `websearch` so that self-hosted deployments could search the web. An admin set it up in managed config, the settings that administrators provision for the app, by configuring one of these search backends: Brave, Tavily, Exa, or a custom endpoint. The tool was not limited to one part of the app, since the release made it available in both the Cowork tab and the Code tab.